Original authorship and intentional submission are the conditions that bring material under the claude-code-playground contributor agreement. Changes or additions to something that already exists qualify too. The material must be sent to Anthropic, PBC to be included in, or to document, a product that Anthropic, PBC owns or manages, which the agreement labels the "Work". Material meeting these conditions is what version 2.2 of the Individual Contributor License Agreement calls a "Contribution".